With one cloud engineer and a short week, a landscaping franchise wants the smallest possible setup for stronger safeguards on its internal estimate-writing tool. The engineer would prefer to skip both storage and key management.

Only one of the two can be skipped. Enterprise Frontier Safeguards (EFS, in beta) on Claude Models on Google Cloud (Anthropic managed) needs a storage bucket that the customer owns. Bringing an encryption key is a choice: a workspace that has no key of its own uses an Anthropic-managed key.

Both resources are added in the same place. The admin opens the Data retention page of the Claude Console, `https://platform.claude.com/data-controls/retention`, and selects **Organization** at the top of the page. The franchise can add just the bucket there and leave encryption to the Anthropic-managed key.